**Q: I assume I can declare `outputFormat` and the timestamps as plain `String` variables when triggering a TRES Finance export, since they're just text anyway?**

No, the variable types are strict. The tres-report-create skill in the TRES Finance plugin for Claude Code states that `outputFormat` must be declared as `ReportOutputFormat`, the `timestamp_*` variables (such as `timestamp_Gte` and `timestamp_Lte`) as `DateTime`, and list filters as `[String]`. A wrong type produces HTTP 400, and no report is created. The same rule adds that params must be passed as GraphQL variables named exactly `exportName`, `exportFormat` and so on.